**I gave my managed agent a `run_linter` custom tool and assumed Anthropic would execute it. The agent called it, the call was allowed, and nothing happened. Why?**

Custom tools are executed by your client. In Claude Managed Agents (beta), once the agent calls a custom tool and the call is allowed, you run the tool and send its output back as a `user.custom_tool_result` event:

```bash
curl -X POST https://api.anthropic.com/v1/sessions/$SESSION_ID/events \
  -H "Content-Type: application/json" \
  -H "x-api-key: $ANTHROPIC_API_KEY" \
  -H "anthropic-version: 2026-10-21" \
  -H "anthropic-beta: managed-agents-2026-04-01" \
  -d '{
    "events": [
      {
        "type": "user.custom_tool_result",
        "custom_tool_use_id": "sevt_abc123",
        "content": [{ "type": "text", "text": "No linting errors found." }]
      }
    ]
  }'
```

`custom_tool_use_id` identifies the call being answered, and `content` is an array of blocks holding what your linter produced.